Lena, a plant geneticist, opens Claude, stares at the empty box and closes it again. AI could help with almost any part of her work, and she doesn't know where to begin.

"Come up with starting use cases for AI," a 5-minute lesson in the Claude Academy course AI Fluency for Scientists (beta), has her think first. Before opening Claude, she answers three questions on her own:

1. Looking at last week, which parts of her work does she wish took less time?
2. What would she do or try with unlimited time?
3. Which parts does she want to keep doing herself, because they need her judgment or keep her skills sharp?

Her answers fill the matching blanks in the prompts of this lesson and later ones.